Every install behind a cooking school's class-booking assistant now runs on a new credential, and the developer wants the previous one shut off. She messages the school's director, who replies that several entries are listed and asks which one to pick.

The credential is the connect token of an MCP tunnel in Claude Enterprise, and revoking it is a job for an Owner (Owner or Primary Owner), which the director is. The steps in claude.ai are:

1. Open the tunnel's page from **Organization settings > Tunnels**.
2. Find the old token by its partial **Token** value.
3. Open that token's three-dot menu and select **Revoke**.

Before the director clicks, the developer confirms that no install of the tunnel stack still uses the old token, because an install disconnects when its token is revoked.